Priya builds a logistics agent that pulls a huge shipment table early in each session. Twenty turns later, the table is still sent with every request, long after the agent took what it needed from it.

Tool use clearing, part of context editing on the Claude API, removes older tool results and leaves a short placeholder so the model knows the call happened. In the Python SDK, Priya calls the beta endpoint:

```python
r = client.beta.messages.create(
    model=MODEL,
    max_tokens=2048,
    tools=TOOLS,
    messages=messages,
    betas=["context-management-2025-06-27"],
    context_management={
        "edits": [
            {
                "type": "clear_tool_uses_20250919",
                "trigger": {"type": "input_tokens", "value": 150_000},
                "keep": {"type": "tool_uses", "value": 1},
            },
        ]
    },
)
```

`MODEL`, `TOOLS` and `messages` hold her model ID, tool definitions and conversation. Clearing fires once the conversation crosses 150,000 input tokens, and one tool use is kept. Each clear invalidates the prompt cache from the edited point forward, so the trigger should be high enough that clears stay infrequent.